# Troubleshooting MCP Setup in Claude Managed Agents (Go SDK, beta)

These entries cover Go programs that connect a Claude Managed Agent to an MCP server, an external server reached by URL that offers tools. Each fix is an argument to `client.Beta.Agents.New` or `client.Beta.Sessions.New`.

**The server is declared, but nothing grants its tools.** `MCPServers` in `anthropic.BetaAgentNewParams` records a `Name` and a `URL` for each server. Access to the tools comes from an `OfMCPToolset` entry in `Tools`:

```go
MCPServers: []anthropic.BetaManagedAgentsURLMCPServerParams{{
    Name: "github",
    URL:  "https://api.githubcopilot.com/mcp/",
}},
Tools: []anthropic.BetaAgentNewParamsToolUnion{
    {OfMCPToolset: &anthropic.BetaManagedAgentsMCPToolsetParams{
        MCPServerName: "github",
    }},
},
```

**The toolset points at the wrong value.** `MCPServerName` takes the `Name` of a declared server, here `"github"`. Compare the two strings, and check that the URL was not pasted in by mistake.

**No credentials reach the server.** Server entries carry no authentication, so inspect the session. A vault is the object that stores credentials for MCP server URLs, and a session attaches one or more vaults through `VaultIDs`, passed beside `Agent` and `EnvironmentID`:

```go
session, err := client.Beta.Sessions.New(ctx, anthropic.BetaSessionNewParams{
    Agent: anthropic.BetaSessionNewParamsAgentUnion{
        OfBetaManagedAgentsAgent: &anthropic.BetaManagedAgentsAgentParams{
            ID:      agent.ID,
            Version: anthropic.Int(agent.Version),
        },
    },
    EnvironmentID: environment.ID,
    VaultIDs:      []string{vault.ID},
})
```

**The compiler rejects `OfBetaManagedAgentsAgent`.** This variant ties the session to a specific agent version, and its name depends on the SDK release. Go SDK 2.16.0 and earlier spell it `OfBetaManagedAgentsAgents`, with a final "s". Check which release the module uses and write the matching name.